`content_sha256` is a read-only String attribute of the `anthropic_beta_bedrock_memory` data source in the Anthropic Terraform provider. It is the SHA-256 digest of the memory's UTF-8 `content` bytes, written as 64 lowercase hexadecimal characters. The server applies no normalization to the content. A client can therefore compute the same hash locally, either for a staleness check or as the value of a `content_sha256` precondition on an update.

```hcl
data.anthropic_beta_bedrock_memory.example.content_sha256
```